**`check_jti` on a federation issuer**

`check_jti` is an optional boolean on a Claude API federation issuer (an OIDC provider registered for workload identity federation) and defaults to true. It controls whether the jwt-bearer exchange enforces JTI single-use, which is replay protection, for tokens from that issuer. The setting applies only to assertions that carry a `jti` claim; tokens without one are accepted without single-use enforcement.

```json
"check_jti": true
```